The `what-if-the-steward-built-this` skill, included in the Claude marketplace plugin What If the Steward Built This, is meant for succession or vendor access decisions. Its description narrows these to decisions that could leave a team unable to run a critical process itself. One case it names for loading the skill is the departure of the only person who knows a workflow.